Remote Assist is a feature of the Zoom Cobrowse SDK, the JavaScript library for real-time co-browsing between a customer and a support agent. With it, the agent can scroll the customer's page. The feature carries a condition: the customer has to consent. The zoom-cobrowse-sdk skill in the partner-built Zoom plugin, kept in Anthropic's knowledge-work-plugins repository, describes it in those terms.